Finding an answer for a customer and wording a reply are treated as separate subjects in Anthropic's Customer Support plugin. A methodology for researching across multiple sources, prioritizing those sources and synthesizing an answer belongs to the skill named `customer-research`. Best practices for communication, guidelines on tone and templates for common scenarios are found in the skill named `response-drafting`.